**`ANTHROPIC_API_KEY` in the TypeScript MCP client tutorial**

`ANTHROPIC_API_KEY` is the environment variable that holds the Anthropic API key for the TypeScript Model Context Protocol (MCP) client tutorial. The key comes from the Claude Console and is written to a `.env` file. Because the key must be kept secure, the `.env` file is then listed in `.gitignore`.

```bash
echo "ANTHROPIC_API_KEY=your-api-key-goes-here" > .env
echo ".env" >> .gitignore
```

Replace `your-api-key-goes-here` with the real key.